Hand-typed model names are scattered through a dental-supply wholesaler's C# ordering tool, and a reviewer asks whether there is something better than loose text. The Anthropic C# SDK has a named constant for Claude Opus 5.6, `Model.ClaudeOpus5_6`, which goes in the `Model` field of a Messages API request:

```csharp
using Anthropic;
using Anthropic.Models.Messages;

var client = new AnthropicClient();
var message = await client.Messages.Create(new()
{
    Model = Model.ClaudeOpus5_6,
    MaxTokens = 1024,
    Messages = [new UserMessageParam { Content = "Draft a backorder notice." }]
});
```

Other Anthropic SDKs spell the same constant in their own style: `anthropic.ModelClaudeOpus5_6` in Go, `Model.CLAUDE_OPUS_5_6` in Java, `Model::CLAUDE_OPUS_5_6` in PHP and `Anthropic::Model::CLAUDE_OPUS_5_6` in Ruby. In Python and TypeScript, the model can be passed as the string `"claude-opus-5-6"`, which is the model ID of Claude Opus 5.6.